Cox Communications reported a 7x return in its first year of AI investment, according to Anthropic's September 15, 2026 article "Building an AI-native revenue organization." The same article says the company cut the cost of validating and enriching sales leads by 86% and brought accuracy up from 18% to 97%. The article introduces Anthropic's guide to rolling out Claude across sales.